**Closing off destructive shortcuts when an agent gets stuck**

Two developers share a workspace for a music practice app, and a Claude Opus 4.6 agent works there too. One keeps unfinished experiments in files the agent has never seen. The repository also runs a safety check that sometimes blocks commits. They don't want the agent skipping the check or clearing out those files to get unblocked.

Without guidance, Claude Opus 4.6 might take actions that are difficult to reverse, such as deleting files. Anthropic's sample prompt for balancing autonomy and safety ends with an instruction about obstacles:

```text
When encountering obstacles, do not use destructive actions as a shortcut. For example,
don't bypass safety checks (e.g. --no-verify) or discard unfamiliar files that may be
in-progress work.
```

Adding these lines covers both worries: the `--no-verify` bypass is named directly, and unfamiliar files are treated as possible work in progress.